**Optimization idea: auto-attach a fresh screenshot to every single result my executor sends for Claude's browser use tool. Allowed?**

Almost. Any result other than a tab-management one may also carry an `image` block, typically a screenshot taken after the action, so Claude gets the outcome without making a separate `screenshot` call. Skip the attachment for `new_tab`, `list_tabs`, `switch_tab`, and `close_tab`, whose results must be exactly one `browser_state` block. When a turn holds several calls, attach the image to the last result that isn't a tab-management call.

Whatever you add, a member's `tool_result` may contain only three content block types: `text`, `image`, and `browser_state`.